The Bajaj Finance connector for Claude is read-only. It retrieves information from the user's Bajaj Finance account, such as loans and dues, and takes no action on that account. Its Claude marketplace listing names three things that the connector never does on the user's behalf: make payments, change the account or submit applications. A user can therefore look up an outstanding due through the connector but cannot pay it there.